`client.beta.organization.apps.projects.tags.update` in the Python SDK sets project tags, labels such as `cost_code`, on a claude.ai project, and it works on archived projects just as it does on others. Reading an archived project's tags works too.

```python
client = anthropic.Anthropic()

project_tags = client.beta.organization.apps.projects.tags.update(
    "claude_proj_01KGp4eZNug9ri4kE35RSppq",
    tags={"cost_code": "CC-4410"},
)
```

This call belongs to the Admin API for project tags, in beta for eligible Claude Enterprise organizations. A tag counts in reports only from the time it's set, so tagging an archived project doesn't relabel the usage that occurred earlier.